**`max_turns`, slash commands and output styles on the client side**

`max_turns` (TypeScript: `maxTurns`) is a Claude Agent SDK option whose replacement in Claude Managed Agents (beta) is simple: count turns client-side. The SDK's output styles and slash commands move to the client as well. You apply them at one of two points in the event flow, either before you send a `user.message` event to the session or after you receive an `agent.message` event from it.